A Claude Tag Slack workspace can be read in two ways through the Anthropic Terraform provider: as the settings it stores on its own, or as the settings in effect once the organization's Slack defaults are applied. The stored view is the default. The effective view also fills every member of the `sources` attribute with the level each value came from. Switching to it takes one Boolean on the `anthropic_beta_claude_tag_slack_workspaces` data source, `include_inherited`; setting it to `false` is the same as leaving it out.

```hcl
include_inherited = true
```